Copying a phrase from a failing train case into a Claude app's prompt may well repair that case. Held-out eval cases, which use other words, get nothing from it, so the change is overfit. A better edit states the mistake as a behavior, in terms that apply to whatever content a case happens to contain. In eval hill-climbing this principle is summed up as "generalize, don't memorize."